Moving a marketing-copy example to another field, such as documentation, means changing what the models are told. How the task gets divided is steered by editing the planning model's prompt. How each piece gets done is shaped by giving the worker models instructions specific to the domain. Details that matter to the application go in as added context parameters. The Claude Cookbook gives these three steps for tailoring its orchestrator-workers recipe, published December 19, 2024.